The MCP proposal that lets an enterprise identity provider (IdP) apply policy controls during Model Context Protocol OAuth flows carries the number 990. Written by Aaron Parecki without a sponsor and dated 2025-06-04, it went through pull request #646 as a Standards Track document and now has the status Final. Its full name is SEP-990, "Enable enterprise IdP policy controls during MCP OAuth flows". For requirements that apply today, the current MCP specification is the authority rather than this record.